An integration hoping to pull the written answer behind a Security posture attestation out of the Compliance API will find it in neither place it might look. The endpoint for current results leaves it out, and an Activity Feed activity doesn't even reveal whether any was written. The text originates on the claude.ai Security posture page, which may pose a question, at times a mandatory one, to the person attesting to a control. That answer, up to 2,000 characters long, is kept as the attestation's comment.